**There are zero guests in this Slack channel and I only see it in one workspace. Why is Claude Tag treating it as restricted when I use our federated connection?**

Check where the channel was created. A channel created at the Enterprise Grid organization level counts as shared across workspaces, even if it appears in only one of them.

That matters under the **Channel only** setting in Claude Tag. In a channel shared across workspaces, channel-only access applies even with no guest present, and it can stop Claude from using a federated connection, meaning a gateway, AWS role, Google Cloud identity, or authorization server connected through **Federated agent access**. If Claude can't use federated connections in that channel, ask from one that has no guests and isn't shared.